**Q: We're about to roll out MCP tools across the company. What actually goes wrong if we let everyone authorize servers on their own?**

The standard Model Context Protocol (MCP) model, in which each user authorizes each MCP server independently, causes four problems in an enterprise:

1. Employees have to understand the authorization details of every MCP server the organization uses, which shouldn't be their job.
2. Security teams can't enforce consistent access policies, since each user authorizes separately.
3. New hires must manually authorize dozens of services during onboarding.
4. When someone leaves, access has to be revoked individually across every service.

MCP's Enterprise-Managed Authorization extension addresses these by making your identity provider, the system behind your corporate logins, the authority that decides on MCP server access.